**`public_mobile_apps_enabled`**

`public_mobile_apps_enabled` covers Claude's mobile apps other than Claude for Intune, such as Claude for iOS and Claude for Android. It is an update type in a `ClaudeOrganizationSettingsUpdated` activity from Anthropic's Compliance API (`GET /v1/compliance/activities`), recorded when the "Mobile app restriction" setting changes to allow or block those apps. A false `current_value` means they are blocked, under "Block unmanaged apps" or "Block all mobile apps". A true or null `current_value` means the setting does not block them, under "No restriction".

```json
{
  "type": "public_mobile_apps_enabled",
  "current_value": false,
  "previous_value": true
}
```